After a deployment change, Viktor's containerized testing tool stops loading and saving credentials. He expected it to carry on unencrypted at worst, and he needs to know what to check.

The file secret store of the MCP Inspector (v2) fails loudly on purpose. It refuses to read or write, and does not fall back to plaintext, in any of these cases:

- the key file is missing, unreadable or empty;
- `MCP_INSPECTOR_SECRET_KEY_FILE` is set to an empty value;
- both `MCP_INSPECTOR_SECRET_KEY` and `MCP_INSPECTOR_SECRET_KEY_FILE` are set.

Viktor can work down that list. He confirms that the key file exists, has content and is readable by the Inspector, which runs as the non-root `node` user in the Docker image. He then checks that the file variable has a value. In his case an old `MCP_INSPECTOR_SECRET_KEY` was still set beside it, so he removes that one.